Lena, a data analyst at a translation agency, finds two different "active time" figures for the same multi-thread agent session and wonders which one her runtime bill follows.

In the Claude Managed Agents beta Sessions API, the usage object `BetaManagedAgentsSessionUsage` has `active_seconds`: the cumulative time in seconds during which the session had at least one thread in running status. This is the duration the session's runtime cost is priced on. When concurrent threads overlap, that shared time is counted once.

The other figure, `stats.active_seconds`, sums each thread's own active time. If two threads ran over exactly the same 60 seconds, the usage figure would count 60 seconds and the stats figure would add both to reach 120. To match runtime cost, Lena uses `active_seconds` from the usage object.